**`Connection problem` and `API Error: Connection lost mid-response` in Auto mode**

In Claude Desktop on third-party (3P) with an LLM gateway, these messages mark one specific kind of Auto mode trouble. The Code tab shows `Connection problem` cards instead of `Auto mode is unavailable` or `Auto mode’s safety check was unavailable`, or a task shows `API Error: Connection lost mid-response` first. Either sign means that responses end before the verdicts of the provider's Auto mode review arrive. The area to investigate is streaming and timeouts.